**When a model gets added or retired, do we have to rebuild and redeploy our Jamf profile so the Claude Desktop dropdown stays accurate? We're on Claude for Government.**

You can leave the profile alone. When Claude Desktop is connected to Claude for Government, new and retired models are reflected in the model picker, the dropdown you mean, without any change to the device's configuration profile. Two conditions still matter. First, model access is controlled through seat tiers in Claude for Government, so the user's seat tier decides which models that user gets. Second, a model can need a newer version of Claude Desktop. That requirement concerns the installed app version, and editing the Jamf profile is not what addresses it.